**Anthropic gave us a later date for one model. Can all the ZDR setup wait until then?**

No, the later date moves less than that. You offer zero data retention (ZDR) to eligible end customers (your own customers) when you run their requests on Claude models that require data retention. The default rule is to finish the setup steps, which include accepting the terms and checking eligibility, before you offer an end customer ZDR on those models.

A later date from Anthropic applies to the specific model it was given for: complete the steps for that model by that date. Other models keep the default rule. Even for the model with the extension, you might need to accept the terms before that date.